# Exercise: which setting wins?

This exercise traces how the beta Python SDK client for Claude Models on Google Cloud (Anthropic managed) resolves its project, workspace, location, and base URL. A shell holds these variables:

```bash
export GOOGLE_CLOUD_PROJECT="infra-project"
export ANTHROPIC_GOOGLE_CLOUD_PROJECT="chat-project"
export ANTHROPIC_GOOGLE_CLOUD_WORKSPACE_ID="wrkspc_01AbCdEf23GhIj"
```

The program creates two clients:

```python
from anthropic import AnthropicGoogleCloud

a = AnthropicGoogleCloud()
b = AnthropicGoogleCloud(project="reports-project")
```

**Project.** Client `a` uses `chat-project`, since `ANTHROPIC_GOOGLE_CLOUD_PROJECT` is read before `GOOGLE_CLOUD_PROJECT`. Client `b` uses `reports-project`, because a value passed at creation beats any environment variable. Had both variables been missing, `a` would use the project that Application Default Credentials (Google's credential lookup) reports, provided the credential type carries one.

**Workspace.** Both clients read `wrkspc_01AbCdEf23GhIj` from the environment. Each project has its own Anthropic organization, so `b` should also pass `workspace_id` with an ID from `reports-project`. With no workspace ID from either place, the client raises an error unless a base URL is set. Organization-level routes, user profile routes, and routes under `/v1/compliance/` need no workspace ID.

**Location.** `ANTHROPIC_GOOGLE_CLOUD_LOCATION` is unset, so both get `global`, and the value should stay there. It doesn't control where inference runs. US-only inference comes from setting `inference_geo: "us"` on each request.

**Base URL.** `ANTHROPIC_GOOGLE_CLOUD_BASE_URL` is unset, so each client derives its URL from the project, location, and workspace ID.

The override that `b` uses has other spellings elsewhere. Go has `Project` and `WorkspaceID`. Java has `.project()` and `.workspaceId()`, while Rust has `.project()` and `.workspace_id()`. C# has `GoogleCloudClientOptions.Project` and `GoogleCloudClientOptions.WorkspaceId`. TypeScript and PHP use `project` and `workspaceId`.